Nothing should be marked for destruction in the first plan when you create an Amazon S3 bucket for Enterprise Frontier Safeguards (beta) customer-owned storage with Terraform, so stop if something is. Every apply, first or later, calls for reading the plan before you type `yes`. Start in an empty folder, because Terraform loads all `.tf` files in it, and check the AWS account:

```bash
aws sts get-caller-identity
```

You also need Terraform 1.5 or later with AWS provider version 5 or 6. Don't edit the Terraform file, and run the prefilled commands from the Claude Console's **Connect storage** dialog.